A managed database vendor handed the developer of a pharmacy stock-reorder agent two addresses: one through a connection pooler running in transaction mode, and one straight to PostgreSQL. She put the pooled address in `store.database_url` and wonders whether the other has any use.

It has two. A self-hosted Claude Managed Agents server with `store.backend: postgres` holds one connection to listen for notifications, and its `migrate` command opens a connection as well. A transaction-mode pooler can carry neither. Because both settings copy `store.database_url` when unset, her current setup would send them through the pooler.

The fix is to give the direct address, or any connection string that bypasses that pooler, to both of these:

* `store.listen_database_url` (`CMA_STORE__LISTEN_DATABASE_URL`)
* `store.migrate_database_url` (`CMA_STORE__MIGRATE_DATABASE_URL`)

The main `store.database_url` keeps pointing at the pooler.